**The 1-10 grading scale**

The 1-10 grading scale is the typical range a grader uses to score Claude's responses in a prompt evaluation workflow, as described in Claude Academy's Claude with Amazon Bedrock course. Higher numbers mean better quality. A 10 marks a perfect answer that leaves no room for improvement. A 4 says there is definitely room for improvement. A 1 is given to a response that is poor or incorrect.